The sales team at a marketing automation company hears that engineering holds a file from Anthropic naming companies that qualify for added safeguards. They ask a developer to load it into the shared CRM for prospecting.

The developer has to decline. That file is the eligibility list for Enterprise Frontier Safeguards (EFS) on Claude Platform, and it is confidential under the company's Agreement with Anthropic. Two limits apply:

* **Use:** checking eligibility is its only permitted purpose, which excludes finding leads.
* **Sharing:** it goes only to people inside the organization who need to see it to perform that check.

A company-wide CRM breaks both limits. The developer should keep the list where only the staff who run eligibility matches can reach it.